**Q: New admin here. Our Claude Enterprise seat migration is coming up and I've been told to "check the user limits" beforehand. Where are they, and what am I checking for?**

Go to Organization settings → Usage and look under Spend limits by user. After Standard and Premium seats become usage-based Claude Enterprise seats, each individual limit counts all of that person's usage, so raise any that won't cover a user's full usage. Review group spend limits in the same pass, because they also stay in place and apply to all usage. Finally, if your organization has set a spend limit for the usage-based seat type, check that one too. Do all of this before migrating.